**Widening retrieval beyond the user's raw question**

One embedding of a question such as "What kind of gifts should I get her?" produces one set of nearest matches in a vector index. To get more relevant product descriptions from a broader, more varied search, the Claude Cookbook's tutorial on retrieval-augmented generation with Pinecone (February 18, 2024, Python, claude-2.1) queries several times instead. Claude is asked for 5 very diverse keywords, and each keyword gets its own embedding and its own Pinecone query, with all matches pooled in `results_list`.

```python
results_list = []
for keyword in keywords_list:
    query_embed = vo.embed([keyword], model="voyage-2", input_type="query")
    search_results = index.query(vector=query_embed.embeddings, top_k=3, include_metadata=True)
    for search_result in search_results.matches:
        results_list.append(search_result["metadata"]["description"])
```